**Q: Westlaw Deep Research has finished. Which call gets the report, and does anything come after it?**

Once the status is "complete", the `cocounsel-legal:deep-research` skill in the CoCounsel Legal plugin has Claude fetch the final report with this call:

```
legal_research_get_deep_research_report(conversation_id)
```

The `conversation_id` argument is the identifier that was returned when the research started. The report itself is the `answer_text` field of the response. That report is the final output of the research lifecycle, which runs from start through polling to report, and no further tool calls are required once Claude has it. What remains is presenting `answer_text` to the user verbatim.